**The PHP LSP Plugin for Claude Code**

PHP LSP is a plugin in the Claude marketplace that brings code intelligence for PHP to Claude Code. It does this by integrating Intelephense, which the plugin's listing describes as a high-performance PHP language server. A language server is a program that analyzes code written in one language and answers a development tool's questions about it, such as where a function is defined.

Several of the plugin's features for `.php` files concern finding things. Go to definition leads from a use of a name to the place where it is declared. Find all references works in the opposite direction, collecting the places where a name is used. Symbol search locates named elements of the code, such as classes and methods.

Other features support writing and checking code. Code completion proposes ways to finish what is being written, signature help shows the parameters that a function or method expects, and real-time diagnostics report problems as the code is worked on.

The plugin also supplies four capabilities out of the box: hover information, code formatting, syntax highlighting and advanced type support.

The listing states what these features are meant to do for Claude. It says that PHP LSP helps Claude better understand how a PHP codebase is structured, and helps it navigate between files, classes and methods with precision.